**How much should we run ourselves?**

Before writing any code for a trip-rebooking assistant, an airline's platform architect has to tell finance how many engineers it needs. That depends on how much machinery the team builds and operates, and how much someone else handles.

Building with Claude offers three paths, and they differ on exactly this point: the control a developer keeps versus the implementation handed to Anthropic.

- **Messages API:** the most control. The developer writes the agent loop (the cycle of calling the model and acting on its tool requests) and runs the tools and infrastructure.
- **Claude Agent SDK:** the middle option. It supplies the agent loop and tool execution inside a process the developer operates.
- **Claude Managed Agents:** the most offloaded. Anthropic hosts the loop, tool execution and runtime.

The architect can size the team by choosing a position along that range.